**Design note: a faster feedback summarizer that stays accurate**

*Goal.* Our service summarizes customer feedback with the Claude API. We want shorter waits, and we want summaries that reflect what customers really wrote.

*Method for speed.* We will copy the procedure of the Claude Cookbook notebook "latency optimization on the Claude API" (https://platform.claude.com/cookbook/latency-optimization-latency-optimization). That notebook can be run directly. It constructs an eval of latency around a sample agent, introduces a single technique at each step, and confirms that the quality of the output remains above a threshold. For us this means each change gets its own trial, so that a drop in quality points to one cause.

*First candidate change.* We will try Claude Haiku 5.5 at `low` effort, the cheapest and fastest level. Effort is that model's main control for speed and cost. In the Python SDK, leaving room in `max_tokens` for thinking:

```python
client = anthropic.Anthropic()

message = client.messages.create(
    model="claude-haiku-5-5",
    max_tokens=1024,
    output_config={"effort": "low"},
    messages=[
        {
            "role": "user",
            "content": "Summarize this customer feedback in 2 sentences: [feedback text]",
        }
    ],
)
print(next(block.text for block in message.content if block.type == "text"))
```

*Method for accuracy.* A hallucination here would be a complaint or claim that no customer made. Three techniques minimize hallucinations: allow the model to express uncertainty, ground the response in direct quotes, and verify claims with citations. For this service, the prompt will permit an answer that the feedback is unclear, ask for supporting quotes from the feedback, and have each claim cite its passage.

*Trade-off to test.* Quotes and citations add output tokens, and more tokens take longer to generate. We will measure that cost against our quality threshold.